**Why a Claude Enterprise bill stays the same after someone leaves**

Lowering the bill on a Claude Enterprise plan requires reducing the total seat allocation. Suppose an organization has 30 seats and takes a departing employee off its member list: it still has 30 seats, one of which is now free to assign to another person, and its bill is unchanged. Freeing a seat without altering the allocation is the effect of removing a member.